**Doesn't "archive" permanently wipe a Claude federation issuer? I want to review retired ones during an audit of our setup.**

It doesn't wipe anything outright. In the Admin API endpoints for Workload Identity Federation (WIF), archiving is a soft delete, and that holds for service accounts, federation issuers and federation rules alike. List responses skip archived items unless you ask for them, so pass `include_archived=true` on the list request to see retired issuers next to the active ones.

The operation is also idempotent: if you archive something that is already archived, the call simply succeeds. One condition can still make it fail. An issuer or service account that a live federation rule references returns `400` until you archive that rule.